**A usage panel that crashes for some accounts**

Several testers of Halima's desktop wrapper see its plan panel throw an error, while everyone else sees their limits normally. Her code, written with the TypeScript Agent SDK, reads `report.rate_limits.limits` without any check.

In `SDKUsageReport`, the structured form of the `/usage` report, `rate_limits` holds the plan's usage rows in `limits` and the usage-credits spend in `extra_usage`. The whole object is `null` when Claude Code couldn't get the plan's usage. One example is a session whose OAuth token lacks the `user:profile` scope. Halima guards the access:

```typescript
if (report.rate_limits === null) {
  console.log("Plan usage unavailable");
} else {
  console.log(report.rate_limits.limits, report.rate_limits.extra_usage);
}
```

Here `report` is the `usage_report` value on the `SDKAssistantMessage` that delivers a `/usage` result. The type is experimental and is exported by Agent SDK v0.3.273 and later.